**Decision guide: can EFS be turned on in an existing linked workspace?**

On Claude Platform, a linked workspace is a workspace tied to one customer's user profile. When that customer is to hold their own bucket under Enterprise Frontier Safeguards (EFS), you either turn on EFS in the existing workspace or replace the workspace. These questions settle which.

**Is the workspace on Legacy zero data retention (Legacy ZDR)?**
If so, EFS can't be turned on for it. Create a new linked workspace for the customer and move their traffic there.

**Is it on something other than Legacy ZDR?**
Then use the Admin API, with a credential that can attach storage. Send a single request that attaches the bucket and also turns off Anthropic Human Review. If the workspace already carries traffic, find out beforehand when and where Access Transparency turns on.

**Did that request return `baa_confirmation_required`?**
The existing workspace is then not the route to take. Create a new linked workspace in the Claude Console instead.

**Does the customer use a key?**
Attach it either in the request that attaches the bucket or in a later request. Whichever you choose, the workspace must stay idle until the key is attached: send nothing through it, including test requests.

| Situation | Action |
|---|---|
| Legacy ZDR | New linked workspace, move traffic |
| Not Legacy ZDR | One Admin API request: attach bucket, turn off Anthropic Human Review |
| `baa_confirmation_required` returned | New linked workspace in the Claude Console |
| Customer uses a key | No requests until the key is attached |